Dmitri, a backend contractor, wants to check the URL of a private tool connection he gave Claude Code last week. He recalls that it was "local", so he opens `.claude/settings.local.json` in the project folder. The entry isn't there, and he starts to suspect that the command failed.

He is looking in the wrong file, because Claude Code uses the word "local" for two different things:

- **Local-scoped MCP servers**, the private per-project connections to external tools, are stored in `~/.claude.json`, which is in the home directory.
- **General local settings** use `.claude/settings.local.json`, which is in the project directory.

To find his server, Dmitri opens `~/.claude.json`, looks under `projects` for the path of the project where he ran `claude mcp add`, and reads the `mcpServers` object inside that entry.